**Worked example: a VS Code developer's first Entra ID sign-in with Claude Code**

Priya uses Claude Code in VS Code. Her admin, Tomas, configured in-app Entra ID sign-in for Microsoft Foundry in the Enterprise Admin Console and left **Entra ID sign-in flow** empty. With in-app sign-in, Claude Code signs Priya in to the cloud provider, and it refuses each prompt until she has done so, in `claude -p` as well.

Her first obstacle isn't hers to fix. Claude Code reports `one of these is missing, too long, or can't be used` and names `tenantId, clientId, authFlow`. Tomas opens the **Connection** page, copies the **Directory (tenant) ID** of the app registration into **Entra ID tenant ID**, and fills in **Entra ID client ID**. Had the organization used Google sign-in and seen `clientId, clientSecret, scopes`, he would have filled in **Google OAuth client ID** and **Google OAuth client secret** and checked **Google OAuth scopes**.

Terminal users sign in with `/login`, but Priya works in VS Code, so she opens a terminal:

```
claude auth login --organization-gateway
```

An empty flow behaves like `device-code`: Claude Code prints `Enter this code on the page` with a code, and she enters it on Microsoft's page in her browser. `Continue as` then appears with an account. She presses Enter out of habit, which cancels the sign-in, and nothing is saved. On the second run she checks that the account is her own, types `y` and presses Enter.

If Microsoft's token hadn't named the account, the question would have been `Did your browser just confirm that you approved this sign-in?`, and continuing is right only if she entered the code herself. Under `/login` the choices are **Yes, continue** and the preselected **No, cancel**.